Claude Duet, a proactive agent, can see deadlines in the apps a user has connected. That visibility has a limit: only the user knows what matters most and how they like to communicate. Claude Duet can better help with reaching goals when it knows those preferences, so the user should tell it about them instead of assuming that the deadlines in connected apps convey them.